Promptable offerings are where a company must accept terms and check which end customers (its own customers) are eligible before offering them zero data retention (ZDR) on certain Claude models. The need for the terms can depend on the product. If the people who use it can't direct or prompt the model, the company's first step is to check whether it needs the terms.